**A cost forecast built on the wrong rate**

For a film subtitling service, an engineer is estimating monthly spend after a move from Amazon Bedrock to Claude Platform on AWS. She copies the discounted rate her company negotiated for Bedrock into the forecast, reasoning that AWS sends the invoice either way.

That assumption breaks the forecast. AWS does remain the invoicing party, with the channel changing to AWS Marketplace, but negotiated discounts and AWS Marketplace private offers don't transfer automatically between Bedrock and Claude Platform on AWS.

Commercial terms for Claude Platform on AWS are set up with the Anthropic account representative. Until that has happened, her forecast shouldn't count on the Bedrock discount or on an existing private offer. The practical order is to contact the representative, settle terms for Claude Platform on AWS, and then fill in the numbers.